**List Memory Stores (`GET /v1/memory_stores`)**

List Memory Stores is a beta endpoint of the Claude API. It uses the HTTP method GET at the path `/v1/memory_stores` and returns memory stores as `BetaManagedAgentsMemoryStore` objects. The example requests for it, whether sent to the Claude API directly, to Claude Platform on AWS or to Google Cloud (Anthropic managed), all carry the same beta header, `agent-memory-2026-07-22`:

```
GET /v1/memory_stores
anthropic-beta: agent-memory-2026-07-22
```